AI Fluency for educators is a course on Claude Academy for faculty, instructional designers, and education leaders. It helps them apply the 4D AI Fluency framework (delegation, description, discernment, diligence) in three areas: course design, learning materials, and teaching practice. The course is one of the "Start here" entries in the Claude for higher education collection.